**Q: What access does the `deadline-mapper` part of `docket-watcher` have? Could it look up a court's local rules online?**

It could not. In the `docket-watcher` template from Anthropic's anthropics/claude-for-legal repository, `deadline-mapper` itself has no MCP and no web access. It applies the rules that the deploying team has configured.

The README's isolation table lists `deadline-mapper` together with the Orchestrator as one tier. That tier does not touch court filings and sees structured JSON only. The table gives it four tools, `Read`, `Grep`, `Glob` and `Agent`, along with a read-only gdrive connector for jurisdiction config. The gdrive connector therefore appears at the level of the combined tier, while the README's statement about having no MCP and no web names `deadline-mapper` specifically.